**When I edit a skill's content, I should be writing for the person who installs it, like user documentation. Correct?**

No, the intended reader is Claude. Step 4 of the skill-creator guide, a reference file in the plugin-dev plugin of anthropics/claude-plugins-official, covers editing a newly generated or existing skill. It says to remember that the skill is being created for another instance of Claude to use.

That shapes what belongs in it. Focus on information that would be beneficial and non-obvious to Claude. The guide suggests considering what procedural knowledge, domain-specific details or reusable assets would help another Claude instance execute the tasks more effectively.